`/claude-api build-eval` is a subcommand that builds an eval, a test of output quality, for a project that lacks one. In latency work on a Claude API application, the eval is what confirms that a change kept quality, which is required before the change is called a win. Profiling, listing options and proposing diffs can all proceed without it. `/claude-api latency-optimize` offers `build-eval` once when it finds no eval, and continues with it in the same session on a yes.